**Stream, History or Preview: Choosing Where to Read Claude Managed Agents Events**

Three sources describe what a Claude Managed Agents session (a beta API) is doing, and each suits a different job.

| Need | Read from |
| --- | --- |
| Everything that has happened in the session | `GET /v1/sessions/{id}/events`, a paginated list |
| Events as they happen | `GET /v1/sessions/{id}/events/stream`, the Server-Sent Events (SSE) stream |
| Assistant text while the model is still writing it | A stream opened with the `event_deltas[]` query parameter (live previews) |

*Choose the list for a transcript page.* The SSE stream carries only live events from the moment of connection onward, so the full history has to come from the list.

*Choose both after a network drop.* The consolidation pattern reopens the stream, fetches the history and removes duplicates by event ID. The fetch returns any buffered events, such as a finished `agent.message`, that were emitted during the gap. Preview deltas missed in that gap cannot be requested again.

*Do not choose the list to replay typing.* The two preview events, `event_start` (which announces an upcoming event) and `event_delta` (which carries a piece of its text), exist only on the live stream. Neither is stored in the session's event list or in any thread's event history.

*Do not choose previews to follow tools or subagents.* A connection previews assistant text on the one thread that it is reading. Tool use, tool results, MCP results and activity on other threads are never previewed there. A subagent's text can be previewed by opening that thread's own stream.